`O_NOFOLLOW` is what the worker uses when it opens memory files in a self-hosted Claude Managed Agents sandbox, and it is the reason Windows is excluded for memory stores (data that Anthropic stores and copies into the sandbox for a session). The host must run Linux or macOS and have a writable `/mnt/memory`. On such a host, the SDK's `EnvironmentWorker` adds the session's memory store directories to the `allowed_roots` and `read_only_roots` lists itself, so no manual entry is needed. Those lists govern the file tools and do not restrict `bash`.